Every hour, Ingrid's monitoring job at a shipping firm wants to know whether any stored procedure notes have changed. Downloading each note's full text just to compare it seems wasteful to her.

The notes are memories managed with `anthropic_beta_memory` in the Anthropic Terraform provider: text documents at paths inside a memory store. When a response uses `view=basic`, a memory's `content` comes back as `null`. Two other fields are always set, whatever the `view`: `content_size_bytes`, the size of the content in UTF-8 bytes, and `content_sha256`, a digest of the content. Ingrid can record both values and compare them on the next check. A different hash or size shows that the text changed, and she learns this without fetching the content itself.